**`platform.claude.com` in the Claude Code sign-in**

`platform.claude.com` receives the sign-in's own tokens from Claude Code in the terminal when a developer is signing in to, or is signed in to, an Enterprise Admin Console organization. Claude Code contacts it for three purposes: to complete the sign-in, to renew it, and to end it. Downloads of the organization's settings use a different host, `api.anthropic.com`.